`still_queued` is the required field of `SDKControlInterruptResponse`, the receipt that `interrupt()` resolves with in the TypeScript Agent SDK on Claude Code v2.1.205 or later. It lists the UUIDs of user messages that were pending when the interrupt arrived. That covers messages still in the queue and messages Claude Code had already taken off the queue for the next turn. Once the session's first turn has started, Claude Code processes the listed messages after the interrupt unless they are cancelled first. It can merge several of them into one turn.

```typescript
still_queued: string[];
```